Swapping two columns in a spreadsheet flipped the winner. A developer of a real-estate listing writer on the Claude API had been showing a judge model the old prompt's listing as A and the new prompt's listing as B for every property. With the columns reversed, the verdicts changed.

This is position bias in pairwise comparison, where an LLM judge sees two responses and picks one. When a variant always occupies the same slot, the slot's influence is mixed into its score.

There are two remedies. One is to randomise, separately for each case, which response is A and which is B. The other is to score both orders for every case and average the two results. With either approach in the eval, neither prompt keeps a fixed position across the properties.